The rule for a furniture shop's help chat is simple: if one Claude model refuses, try another. Its developer begins writing code to pull a discount token out of each refusal and thread it into the next call, and wonders whether the plumbing is needed.

It isn't in this case. The token belongs to fallback credit, a beta Claude API feature that bills a retry as if the conversation had started on the fallback model. Claude Platform has two other routes, server-side fallback and client-side fallback, and each one applies this credit for you. Pick either when there is no custom retry logic to run.

Redeeming the token by hand suits code that owns its retry. That path means sending `fallback-credit-2026-07-01` on both Messages API requests and copying the token from `stop_details` into `fallback_credit_token`.